**Get RBAC Role: example 200 response**

Get RBAC Role (`GET /v1/organizations/rbac_roles/{rbac_role_id}`) is a beta Claude API endpoint, for Claude Enterprise organizations only, that returns one RBAC (role-based access control) Role. Its example HTTP 200 body has six fields: `id`, `created_at`, `display_name`, `source`, `type` and `updated_at`. The top-level `type` is `"rbac_role"`.

```json
{
  "id": "rbac_role_016J8xVtKpDq3Wy9ZmN2hR4s",
  "created_at": "2024-10-30T23:58:27.427722Z",
  "display_name": "Project Editor",
  "source": {
    "type": "built_in"
  },
  "type": "rbac_role",
  "updated_at": "2024-10-30T23:58:27.427722Z"
}
```